A freshly issued server certificate for an MCP tunnel on Claude Platform (research preview) lasts 90 days by default, and a weekly renewal job should not replace it at every run. With a 30-day threshold, each run does nothing while the certificate has more than 30 days left and renews once it no longer does. Thirty days is 720 hours, so the scheduled command carries `--renew-before=720h`:

```bash
setup renew-cert --output dir:/path --renew-before=720h
```